**Review triggers for the Zoom plugin's Scribe skill**

The Scribe skill, which covers Zoom's file/storage transcription service within the partner-built Zoom plugin for Claude (anthropics/knowledge-work-plugins), states when it should be re-reviewed. One trigger is a change to this file:

```
api-hub/ai-services/methods/endpoints.json
```

A second trigger is the Zoom AI Services docs renaming the Build/API credentials again. The third is the quickstart sample changing its webhook or upload patterns. The skill lists these under the heading "Review Trigger" in `versioning-and-drift.md`.